**Jumping to the line that changed**

Students using a classroom robotics kit ask Claude to turn off debug mode in their robot's settings. The kit's editor should scroll to the altered line and highlight it, but the developer has been searching the text to guess the position.

The position is reported by the Claude API's code execution tool. Claude edits through the `str_replace` command of the `text_editor_code_execution` sub-tool, supplying `path`, `old_str`, and `new_str`:

```json
{"command": "str_replace", "path": "config.json",
 "old_str": "\"debug\": true", "new_str": "\"debug\": false"}
```

The result describes the edit:

```json
{
  "type": "text_editor_code_execution_str_replace_result",
  "old_start": 3, "old_lines": 1,
  "new_start": 3, "new_lines": 1,
  "lines": ["-  \"debug\": true", "+  \"debug\": false"]
}
```

The editor can scroll using `new_start`, size the highlight with `new_lines`, and show the diff in `lines` as a tooltip. Editing a file that doesn't exist yields the `file_not_found` error code.